Ingestion speed and a person's editing speed are different things, and a rule about rapid Security posture attestation changes should measure the second, which is why it counts by `created_at`. Late arrivals from the Compliance API Activity Feed add a further requirement: the count must include everything you have stored, so that a straggler is grouped with activities stored before it. An alert goes out only when the group holds something stored since the previous run. Anthropic's sample burst-of-changes rule combines these behaviors.